Four Claude add-ins exist for Microsoft 365, and all four are now generally available. The step that made this true, as Anthropic reported in its Claude changelog, was the end of the public beta for the add-in that works with the Outlook inbox and calendar. That add-in is Claude for Outlook, which is now available on all paid plans.